In Go it was a constant, and in the other Claude client SDK languages an exception class: from November 4, 2026, each code that identifies a Claude API error had one of its own. Code could single out one cause of an error with no need to parse the response body, and the error itself carried the code, message and details from the API. An update to the latest SDK version was the prerequisite for this feature, called error codes.